**Strange one. The same computer use agent on Claude Fable 5.2 runs fine in our Amazon Bedrock deployment and dies with a 400 in Microsoft Foundry. Same tool list in both, with `computer_20251124`. Is Foundry misconfigured?**

That difference is expected and doesn't point to a misconfiguration. Claude Fable 5.2 rejects `computer_20251124`, the earlier computer use tool, with a 400 error on all platforms but one, and the one is Amazon Bedrock. Your Bedrock deployment is passing because of that exception.

For the Microsoft Foundry deployment, swap the declaration to the computer use toolset, `computer_toolset_20260801`. You would hit the identical 400 if you pointed the unchanged agent at `claude-fable-5-2` on the Claude API, Claude Platform on AWS or Google Cloud, so plan the same edit for any of those.